Each round of a pub-quiz host bot has its own rules: picture clues, double points, one-word answers. When a round ends, the backend replaces the text of the `system` field with the next round's rules and resends the evening's conversation to the Claude API. Teams notice a longer pause at the start of every round.

Rewriting `system` partway through is an edit to something already sent, and it can restart the prompt cache. The history that was being read from cache then has to be processed again before the first token appears.

The append-only way to deliver new instructions is a mid-conversation system message. The developer leaves the original `system` text exactly as first sent and adds the new round's rules as a system message at the current point in the conversation. Usage data, not a reading of the code, then confirms whether cache reads continue across rounds.